**Which resources sit under `beta:`**

`beta:` is the prefix that the `ant` CLI gives to Claude API resources still in beta. Agents, sessions, deployments and environments are among them. Nested resources continue with further colons, so the events belonging to a session are addressed as `beta:sessions:events`.

```bash
ant beta:agents retrieve --agent-id agent_01...
ant beta:sessions:events list --session-id session_01...
```